**Adding a hostname takes two steps**

Letting self-hosted Claude Managed Agents sandboxes reach one more host through the egress gateway involves an edit and then an apply. The edit puts the exact public hostname, without wildcards, on the server's `egress.allowed_hostnames` list. How to apply it depends on the platform. Kubernetes operators follow the procedure named "Apply a change to the settings file", and Docker Compose operators run `docker compose up -d`.